**Keeping your cursor line when editing a Claude Code prompt outside the terminal input**

With the cursor on, say, the eighth line of a long prompt, an editor that accepts a line number will open at that eighth line. Only editors with line number support were covered by this improvement, which Claude Code shipped on September 30, 2026, in release 2.1.286. The feature is the external editor, reached with Ctrl+G.